**Reading a summary without losing the prompt cache**

To see a summary in your terminal during a Claude Code session while keeping the prompt cache, you need a command that adds to the conversation instead of rewriting it. Compaction with `/compact` swaps the message history for a summary, so the next request no longer shares a prefix with the old history. The command that only appends its summary as output is `/recap`.